`slack_parent_channel` is the source type that the Claude Tag API (beta, Claude Enterprise organizations only) reports when a code channel takes a value from its parent. A code channel is a Slack channel started from another channel, the parent. As long as the parent is a public channel in the same workspace, it counts as an inheritance level between the code channel and the workspace, supplying the instructions and the environment and nothing else. Code channels also relax the `mention_only` reply mode: there, Claude replies to a person's messages even with no mention.